`limit`, spelled `Limit` in C# and Go and `.limit()` in Java and Rust, controls how many items each page of a Plugins API list holds for a Claude Enterprise organization. It does not cap the total where the SDK or the `ant` CLI fetches additional pages automatically. This Python loop uses pages of 20 and continues to later pages as needed:

```python
client = anthropic.Anthropic()

plugins = client.organization.plugins.list(owner_type="organization", limit=20)

for plugin in plugins:
    print(f"{plugin.id}: {plugin.name}")
```